**The `usage` field in streaming input mode (Claude Agent SDK)**

`usage` on a Claude Agent SDK result message has a narrow scope in streaming input mode, the mode in which a single `query()` call carries several user turns and every turn ends with its own result message. The field reports token usage for that one turn only. Within the turn it counts the main agent loop and leaves out any subagents that the turn ran. This holds in both the TypeScript and Python SDKs, so `usage` gives neither a total for the call nor a count of subagent tokens.